# Worked example: a refund request moves from intake to its owner with Claude Tag

Priya looks after a Slack intake channel. Claude wasn't a member, so she ran `/invite @Claude` and then gave Claude Tag its standing role:

```text
@Claude remember for this channel: when someone tags you on a request, check whether it duplicates something already reported, answer it directly if the answer exists, and otherwise route it to the right owner with a one-line summary. Track recurring themes.
```

A colleague tags `@Claude` on a post asking for refunds on partial orders. Under the role, Claude checks for a duplicate and looks for an existing answer in what the channel has settled so far, which means its channel memory and its own earlier threads. None of this needs a connected app, because triage works on Slack content alone. A Linear or Jira connection would add the option of filing the routed item as a ticket, and a Google Drive or Notion connection would let Claude read decisions or a runbook kept in a doc.

The request belongs to the payments engineers. Their channel, #payments-eng, is public and has both Priya and Claude in it, which are conditions for forking. From inside the request's thread she writes:

```text
@Claude !fork #payments-eng take this request: the reporter needs refunds on partial orders, and their screenshots and the duplicate check are in the linked thread.
```

Claude opens a new thread in #payments-eng with the request as background and leaves a link in the original thread. The colleague can follow progress without being asked for the details again. When someone corrects a routing choice and the correction lands in channel memory, later routing gets more accurate.